Native SDK callbacks into a C++/CLI wrapper will crash, according to the Zoom plugin's Windows Video SDK UI Integration Guide, if nothing stops the .NET garbage collector from moving or collecting the managed object that native code refers to. The remedy the guide marks as critical is to store the managed reference inside the native class in a GC-safe holder. That holder is `gcroot<T^>`, made available by including `<vcclr.h>`.

```cpp
#include <vcclr.h>  // For gcroot

class NativeEventHandler : public INativeEventListener {
private:
    gcroot<MyLibraryWrapper::ManagedWrapper^> m_managed;  // GC-safe ref
};
```